**My bot opens every conversation with a greeting before the person types anything. A 2024 forum post says the first message sent to Claude has to be from the user. Do I need to drop the greeting from the history?**

That post likely predates October 8, 2024. On that date Anthropic loosened the turn-order restrictions in the Messages API, and the first input message no longer had to be a `user` message. Your greeting can stay at the start of the history as an `assistant` message.

The same update removed a second rule. Consecutive `user` messages, or consecutive `assistant` messages, were combined into a single message instead of causing an error.